**Whose mapping the enforced Default follows**

At an engineering consultancy, a developer named Oskar added a line to his project's Claude Code settings that points Opus 4.6 at a test inference profile on Amazon Bedrock. With the Default model selected, his requests still go to the company's production profile, and he suspects a typo.

His file is fine. The administrator set `enforceAvailableModels` in managed settings, the settings that the organization controls. When that key is set there, the enforced Default model resolves through `modelOverrides` (the map from Anthropic model IDs to provider IDs) from managed settings only. An admin's mapping, such as a version pinned to an inference profile ARN, is honored in the enforced Default, and overrides from user or project settings do not affect it.

To change where the Default goes, Oskar has to ask the administrator to edit the `modelOverrides` entry in managed settings.